Dmitri is a developer who already signs in to QuickDesign on the web and from his terminal. He has just connected it to claude.ai too, and he is curious whether claude.ai now holds the same credential as those other logins.

It holds a different one. claude.ai connects to QuickDesign's remote MCP server through an OAuth flow, and the QuickDesign skill states that tokens issued this way carry their own audience value:

```
aud: 'mcp'
```

That scoping makes them distinct from the user's regular CLI and web JWTs, the tokens behind the `quickdesign` command-line tool and the website. claude.ai receives its token in the background after Dmitri clicks **Allow** on the consent screen at `my.quickdesign.io/mcp/authorize`. The account behind the tokens is shared: the skill says the CLI path and the MCP path use the same identity and the same credit pool.